Moving Claude Design projects to claude.ai artifacts leaves records in the Compliance API activity feed (`GET /v1/compliance/activities`). At a HIPAA organization, a member who is shown a statement about the move and then chooses to go ahead generates `design_project_statement_accepted`. The start of a migration run by a member, which publishes the projects as artifacts, is logged as `design_systems_migration_started`, and its `project_types` lists which types of project the run publishes.